**Code review: the wrong channel ID in a Claude Tag API query**

This Python change builds a query parameter for the Claude Tag API, the beta API that manages Claude Tag in Slack for Claude Enterprise organizations. Here `channel` is a channel object parsed from an earlier JSON response.

```python
params = {"slack_channel_id": channel["id"]}
```

**Reviewer:** This returns `400`. The name `slack_channel_id` means different things in different places. As a query parameter it expects Slack's own ID. In a request body or a response it holds the `id` issued by the Claude Tag API. `slack_workspace_id` splits the same way.

The `id` on a channel is API-issued and begins with `slch_`, while Slack's channel IDs begin with `C` or `G`. Bodies and responses always keep Slack's own IDs under `slack`, so read the value from there:

```python
params = {"slack_channel_id": channel["slack"]["channel_id"]}
```

**Author:** Is the workspace filter the same?

**Reviewer:** Yes. The `id` on a workspace starts with `slws_`, and the query parameter wants the value from `slack.workspace_id`. That one starts with `T`, or `E` for an Enterprise Grid. It is what Slack calls the team ID, because Slack's API uses "team" for a workspace. Don't substitute a `wrkspc_` value: that identifies a Claude Platform workspace and has nothing to do with this.

If you validate input early, mirror the API's checks. A Slack ID in a query parameter, or under `slack` in a body, gets `400` when its first letter is wrong, when later characters include anything besides capital letters and digits, or when it runs past 32 characters. Values prefixed `capp_`, `btgt_`, `apc_`, or `apr_` are API-issued too (Bundle, Bundle target, Bundle credential, domain entry) and are never Slack IDs.